**When the direct route is still allowed**

Adding a forward proxy under `mcpServers` in the Helm chart's egress policy leaves a running Claude Enterprise MCP tunnel stack with its direct route to Anthropic intact. That state lasts until you have checked that each pod, not just one of them, connects through the forward proxy. Only then do you make a second change that takes the direct route away from the pods. This second change, which applies when the forward proxy was added that way, is called finishing the egress policy.